Workload Identity Federation (WIF) gives a pod on Azure Kubernetes Service (AKS) two routes to the Claude API. With Entra Workload Identity, the pod redeems its Kubernetes-projected service account token for a Microsoft Entra token, and Anthropic has your Entra tenant registered as the federation issuer. With WIF with Kubernetes, the pod presents the projected token to Anthropic directly. That second route skips the Entra exchange and registers the AKS cluster's OpenID Connect (OIDC) issuer with Anthropic instead of the tenant.